**Tracking permission restrictions on MCP tools with the Compliance API**

Setting a permission restriction on a tool of an MCP (Model Context Protocol) server leaves a record in Anthropic's Compliance API, and so does clearing that restriction. The record says who acted in `actor`, which server was involved in `mcp_server_id` and `mcp_server_name`, and which tool in `tool_name`. It can also hold `max_permission`, `action` and `attestations`, none of which is required. In the list from `GET /v1/compliance/activities`, the record has the type `mcp_tool_policy_updated` and the shape called McpToolPolicyUpdated.